**Q: I assumed renewal-tracker's CLM scan keeps running as an ongoing sync and picks up every contract's date. Is that how it works?**

It isn't. In the commercial-legal plugin of Anthropic's claude-for-legal repository, Mode 3 of the renewal-tracker skill scans the contract lifecycle management (CLM) system and DocuSign as a one-time bulk load into the renewal register. After that load, new renewals are ingested at review time, when a contract review hands off a renewal record. The scan also won't resolve every date. It works from metadata, and any agreement whose renewal date can't be determined that way is flagged, because a human needs to read that contract.